`client.Post` in the Anthropic Go SDK takes four arguments when it calls an undocumented endpoint: a context, the endpoint path, the request parameters, and a pointer to the variable that receives the result. It returns an error, which the caller checks. The third argument is flexible. It can be an `io.Reader`, a `[]byte`, a value that `encoding/json` can serialize (a `map[string]any`, for example), or one of the library's own "...Params" structs.

```go
params := map[string]any{"my": "object"}
var result *http.Response

err := client.Post(context.Background(), "/unspecified", params, &result)
if err != nil {
	panic(err.Error())
}
```